`create_release` and `update_release` are the TestDino tools for release changes. The `testdino-releases` skill, which belongs to the TestDino plugin in the GitHub repository anthropics/claude-plugins-community, names them in the fourth and last step of its preferred flow: "Use `create_release` or `update_release` for release changes." The earlier steps in that flow cover calling `health` when the `projectId` is unknown and reading releases with `list_releases` or `get_release`.